Two teammates install Claude Code on Windows the same morning, and both get `Failed to download binary`. One assumes that whatever fixes his machine will fix hers, but their underlying errors differ.

His reads `The process cannot access the file`, which is a locked file. He needs to clear the Claude Code downloads folder. Hers mentions `schannel`, which is a TLS error, as is `SSL/TLS secure channel`. She needs the TLS or SSL fixes, such as enabling TLS 1.2 in Windows PowerShell 5.1 or getting a corporate proxy's CA trusted.

After removing the cause, each of them runs the install command again. The same pairing holds when the install script prints `Failed to get latest version` or `Failed to get manifest`. The specific error follows the first colon in PowerShell, or sits in the `curl` line above the message in CMD.